**PHP type hints on `MessageParam` now throw `TypeError`**

*My helper is declared as `send(MessageParam $message)`. After upgrading the Claude SDK it rejects every message. What type do I put there?*

List the three role classes. In the PHP SDK for Claude API version `2026-10-21`, messages have one class per role, and no object is a `MessageParam` any longer. That has two effects: `instanceof MessageParam` evaluates to false, and any parameter or return type that names `MessageParam` makes PHP throw a `TypeError`. Replace it with a union type:

```php
// Before
function send(MessageParam $message): void {}

// After
function send(UserMessageParam|AssistantMessageParam|SystemMessageParam $message): void {}
```

Review your `instanceof` checks as well, since they now simply come out false.